**Decision guide: what to pass to `anthropic.files.upload` in Ruby**

The Anthropic Ruby SDK accepts several kinds of value for a Claude API parameter that represents a file upload. Raw contents, a `Pathname` and a `StringIO` are among them. The right one depends on where the data lives and how much control you need.

**The file is on disk, and it may be large.** Use a `Pathname`. It sends the file name along and avoids paging a big file into memory.

```ruby
anthropic = Anthropic::Client.new
require "pathname"

file_metadata = anthropic.files.upload(file: Pathname("/path/to/file"))
puts(file_metadata.id)
```

**The contents are already at hand.** Pass them directly, either raw or as a `StringIO`.

```ruby
file_metadata = anthropic.files.upload(file: File.read("/path/to/file"))
```

**You want to choose the file name, the content type, or both.** Wrap the contents in `Anthropic::FilePart`, which takes `filename:` and `content_type:`. The `"..."` below stands for the content type you want to send.

```ruby
file = Anthropic::FilePart.new(File.read("/path/to/file"), filename: "/path/to/file", content_type: "...")
file_metadata = anthropic.files.upload(file: file)
```

**All you have is a raw `IO` descriptor.** The SDK takes it, at the price of retries, which are disabled for that upload. A descriptor might be a file or might be a pipe, the library has no way to determine which, and a pipe cannot be rewound.

In each case the upload call returns file metadata, and its `id` is read as `file_metadata.id`.